An insurance-quote comparison site has finished investigating its rate-scraping agent and wants to put it back to work. The developer searches the SDK and the `ant` CLI for a method and finds none.

On a self-hosted Claude Managed Agents server, the developer can unpause with a plain HTTP request. The agent's `status.type` must read `paused` first. If the request goes out earlier, a worker can run an open tool call without any message from the client, or the agent can answer an earlier message.

```bash
curl "$ANTHROPIC_BASE_URL/v1/agents/agent_local_011CYm1BLqPXpQRk5khsSXrs/unpause" \
  -sS \
  --fail-with-body \
  -X POST \
  -H "x-api-key: $ANTHROPIC_API_KEY" \
  -H "anthropic-version: 2026-10-21" \
  -H "anthropic-beta: managed-agents-2026-04-01"
```

Here `x-api-key` carries the server API key. A developer with a single sign-on token sends `Authorization: Bearer $ANTHROPIC_AUTH_TOKEN` in its place. The response is the agent, with `status.type` set to `active`.